**Remembering an approval in TypeScript (Claude Agent SDK)**

To let future sessions skip the prompt for matching tool calls, a TypeScript application returns a suggested permission rule along with its approval. Its `canUseTool` callback, which answers Claude's approval requests, takes `{ suggestions = [] }` from the third argument and runs the lines below. Requests with `suppressAlwaysAllowRule: true` in their options (Agent SDK v0.3.268 or later) should not be offered this choice. The saved rules travel in the `updatedPermissions` field.

```typescript
const persist = suggestions.filter((s) => s.destination === "localSettings");
return { behavior: "allow", updatedInput: input, updatedPermissions: persist };
```